Both ways of continuing a manual Claude tool loop in Go rely on the latest reply being in the history. A paused turn (`pause_turn`) jumps back to the top with `continue` and re-sends `messages`, and a `tool_use` turn adds a user message of results behind the reply that asked for them. One early line serves both. As soon as the request is known to have succeeded, and before the stop reason or any tool call is examined, the loop appends `resp.ToParam()`.

```go
if err != nil {
    log.Fatal(err)
}
messages = append(messages, resp.ToParam()) // before stop-reason checks and tools
```